**`mcp-client-2026-09-15` and the purpose of beta headers**

`mcp-client-2026-09-15` is a Claude API beta header, one of three that the Messages API accepts for MCP tunnels on Claude Platform, the research preview that reaches private Model Context Protocol servers. Headers of this kind open access to experimental features and new model capabilities before those become part of the standard API. In a Python SDK call to `client.beta.messages.create`, the value is passed like this:

```python
betas=["mcp-client-2026-09-15"]
```